**Seeing a screen, moving a mouse, typing on a keyboard**

To work inside a desktop environment, Claude has to see the screen and send mouse and keyboard input. In the Claude API, Claude requests these actions in `tool_use` blocks, and your application performs them, because Anthropic supplies the schema but not the execution. The tool that covers screenshots plus mouse and keyboard control is the computer use tool, one of the Anthropic-schema client tools.